A computational biologist is writing the methods paragraph of a paper. A coauthor wants the exact settings used to train the atlas model, and asks why the logs show two training runs on the same reference cells.

The `transfer_labels` function in the scvi-tools label transfer guide, from Anthropic's bio-research plugin, trains the reference in two stages. It first trains an scVI model, which uses no labels, with `n_latent=30` and `max_epochs=200`. It then initializes scANVI from that scVI model, pointing it at the cell type column and naming the unlabeled category "Unknown", and trains it for at most 50 epochs.

```python
scvi.model.SCVI.setup_anndata(adata_ref, layer="counts", batch_key=batch_key)
scvi_ref = scvi.model.SCVI(adata_ref, n_latent=30)
scvi_ref.train(max_epochs=200)

scanvi_ref = scvi.model.SCANVI.from_scvi_model(
    scvi_ref,
    labels_key=cell_type_key,
    unlabeled_category="Unknown"
)
scanvi_ref.train(max_epochs=50)
```

`cell_type_key` defaults to `"cell_type"`.